A newsroom developer wants her agent to set up a recurring cloud job that compiles morning headlines. She added the scheduling tool to her allow list, but each attempt to create the job still stops at her approval code.

The tool is `RemoteTrigger`, and the Claude Agent SDK treats some of its calls specially. No allow rule approves a `RemoteTrigger` call that creates, changes, or runs a cloud scheduled task. Her `canUseTool` callback, which decides calls that still need approval, has to allow or deny each one that reaches it.

Not every such call gets that far. `bypassPermissions` mode approves these calls before the callback runs, and auto mode's classifier can approve them too. If she counts on the callback to review every schedule change, those two modes can take the decision away from it.